**Worked example: putting a local web app online with Ngrok Agent Skills**

Suppose a developer has a JavaScript web app running on a laptop and wants it reachable from the internet. The Ngrok Agent Skills plugin has skills that match each part of the job.

**The plugin.** Ngrok Agent Skills is listed in the Claude marketplace and can be added to Claude from claude.com/marketplace/plugins/ngrok-agent-skills. The listing presents it as a way to expose local services, route and secure traffic, receive webhooks, and more.

**Authentication.** If the developer has never authenticated with ngrok, `ngrok-setup` is the relevant skill. It detects what is installed already and walks through the one-time authtoken step. It readies whichever surface, or way of using ngrok, the task requires: the agent CLI, an SDK, or infrastructure-as-code.

**The tunnel.** Making the app public is the work of `expose-localhost`, which starts an ngrok tunnel to expose a local service to the public internet. The web app is an HTTP service, which the skill handles. Had the target been SSH, RDP or a database, the same skill would apply, because it also handles raw TCP. OAuth or a WAF (web application firewall) can optionally be added via Traffic Policy.

**The surface.** The developer may prefer to work in code. The `ngrok-surfaces` skill explains how to apply an ngrok endpoint and Traffic Policy on the surface actually in use. Its coverage includes the agent CLI with `ngrok.yml` and the ngrok SDKs for Go, JavaScript, Python and Rust, so this app's language is among those covered.